A request to Claude Code can leave requirements unstated or allow more than one reading. In that situation Claude can present a question with a set of options for you to choose from. Under the default behavior, the question remains open for as long as you haven't responded. The built-in tool that produces these multiple-choice questions is named `AskUserQuestion`.